**Q: What does the connector options report in Claude for Manufacturing onboarding actually look like?**

The connector options step of the `onboarding` skill produces one table, with one row for each system the plant named that falls outside the four supported connectors. The columns are System, What exists, Route and Next step. One of the skill's example rows reads:

| System | What exists | Route | Next step |
|---|---|---|---|
| SolidWorks | No vendor MCP found | Export (already running) | Nothing needed; revisit if a vendor MCP appears |

The route takes one of three values: `custom-connector`, export (already running), or planned, which means the plant has said it is moving systems.